A talent acquisition partner has been handed a vague request: find people for the company's new team that will sustain and grow its use of AI. He asks which kinds of expertise the roster needs.

Anthropic's Enterprise AI Transformation Guide for Life Sciences calls this team a center of excellence and says it should include three kinds of members. Technical architects understand integration and data flows. Domain experts, drawn from each major function, translate scientific needs into AI opportunities. Data scientists tune performance and spot emerging capabilities.

The guide pairs this mix with its call for cross-functional representation that prevents siloed thinking. In practice, he checks the roster against all three categories and makes sure that every major function contributes a domain expert, not just one or two of them.